**Q: A colleague told me the Claude GitHub app is mandatory, and that the Claude Code action has no way to run without it. True?**

A: No, the app is the default rather than a requirement. The Claude Code GitHub Action (anthropics/claude-code-action) authenticates through the Claude GitHub app unless you choose otherwise, and that default path needs the `id-token: write` permission so the app can get its OIDC token.

If you don't want to use the GitHub app, you can provide a `github_token` input to the action instead. Claude then operates with the token you supplied.